**`Claude Code may not be enabled for your organization`**

Startup or `/login` reports this after the `/managed/settings` request to a Claude apps gateway gets a 403. The gateway's own settings route never answers 403, so the status comes from the `access_control` IP checks or from a proxy or web application firewall (WAF) in front of the gateway. The developer remains signed in. Look in the audit log for `access.denied` at the time of the failure, since IP-check denials are recorded that way with the reason. Correct the `access_control` lists or the front end, then have the developer start `claude` again.